To move from an older Claude Desktop layout to the single-message-box home screen of version 4 or later, a Claude for Government user selects Check for Updates in the app's menu. When that isn't possible, the IT administrator is the person to ask for the update. Anyone unsure which version they run can read the number in front of the first dot, shown by opening About from the app's menu.